# Session Housekeeping in Claude Managed Agents with cURL

A session in Claude Managed Agents (beta) is a run of an existing agent inside an environment. Over raw HTTP, four routine operations on sessions all live under `/v1/sessions`, and they share one set of headers:

```bash
HEADERS=(
  -H "Content-Type: application/json"
  -H "x-api-key: $ANTHROPIC_API_KEY"
  -H "anthropic-version: 2026-10-21"
  -H "anthropic-beta: managed-agents-2026-04-01"
)
```

Reading is done with `GET`. The bare collection path lists sessions, and appending a session ID returns the details of that one session:

```bash
curl https://api.anthropic.com/v1/sessions "${HEADERS[@]}"
curl https://api.anthropic.com/v1/sessions/$SESSION_ID "${HEADERS[@]}"
```

Interrupting a running session is expressed as an event. You post it to the session's `events` path, wrapped in the `events` array, and the `user.interrupt` object here needs nothing but its `type`:

```bash
curl -X POST https://api.anthropic.com/v1/sessions/$SESSION_ID/events \
  "${HEADERS[@]}" \
  -d '{"events": [{"type": "user.interrupt"}]}'
```

Deletion reuses the URL that returns a session's details and changes the HTTP method:

```bash
curl -X DELETE https://api.anthropic.com/v1/sessions/$SESSION_ID \
  "${HEADERS[@]}"
```

Agents, the definitions that sessions refer to, have a collection of their own. Listing them follows the same pattern as listing sessions, with the same beta header:

```bash
curl https://api.anthropic.com/v1/agents "${HEADERS[@]}"
```

Of these five calls, only the interrupt carries a request body. The others are identified entirely by method, path and headers.